A project plan at an expense-report automation company has one line reading "hook up cloud accounts," assigned to a single engineer for an afternoon. The company wants to offer zero data retention (ZDR) to end customers that Anthropic approves, and it reaches Claude through more than one cloud.

That line splits by platform. Claude Models on Google Cloud (Google managed) needs linked Google Cloud projects, and Amazon Bedrock needs linked AWS accounts. The company can't unlink either kind itself, so it links the ones named in Anthropic's guidance on using user profiles on a cloud platform. Microsoft Foundry works differently: the company asks its account team to link its Foundry organization.

Linking doesn't settle routing. On all three, ZDR can cover the whole account, project, or subscription, so the account team should also be asked how to send approved traffic.